Step 1, separating traffic, opens the Claude Platform path on which a vendor's customers (end customers) apply to Anthropic for zero data retention (ZDR). The vendor creates and tests two workspaces: one with ZDR and one with 30-day retention. On this path a customer is "eligible" for the ZDR workspace only when Anthropic has approved it. Before that, all of the customer's requests to models covered by the Platform Zero Data Retention terms go through the 30-day-retention workspace.